The sign-in code in Claude for Microsoft 365 is the short code that the Claude pane shows after a Claude for Government user selects **Log in**. It is valid for 10 minutes. After that time the pane offers **Start over**. Claude for Microsoft 365, the Office add-in for Excel, Word, and PowerPoint, is in early access in Claude for Government.